**Q: Product wants a simple status ticker for our Claude Sonnet 5.6 agent: what it's doing next, with none of the deliberation. Must I filter the reasoning out myself?**

No filtering is needed, because the Messages API has a setting for this. Progress updates are the notes that Claude Sonnet 5.6 writes between tool calls. Setting `display` to `"updates"` in the thinking configuration returns only a summary of each progress update, with no reasoning summaries:

```json
"thinking": {"type": "adaptive", "display": "updates"}
```

This value requires the `thinking-display-updates-2026-08-18` beta header, so send that with the request. The other value, `"summarized"`, includes summaries of the reasoning too, which is what your ticker is meant to leave out. In the interface, render `text` blocks and non-empty `thinking` blocks in the order they arrive.